Model and service tier are not always enough to isolate a single Claude API price. Where traffic on one model and tier is priced differently along another dimension, dividing its combined cost by its combined tokens mixes those prices together. The Usage and Cost Analytics API lets the rows be split further on `GET /v1/organizations/analytics/cost` and `GET /v1/organizations/analytics/usage`, and the split has to be requested on both. The dimensions for this are `context_window`, `speed` and `inference_geo`, needed only where prices actually differ by them.